**Which tool to use when configuring Claude Desktop for a third-party provider**

An administrator connecting Claude Desktop to a third-party inference provider has to know which fields that provider needs, whether the values typed in are valid, and which outbound network destinations to allow. One tool inside the app answers all three questions: it lists the provider's required fields, checks values as they are entered, and works out the network egress allowlist from the chosen settings. That tool is the in-app configuration window, the recommended method for setting up Claude Desktop on 3P (third-party inference).